**Claude Security as an MCP connector**

Claude Security is available as an MCP (Model Context Protocol) connector in Claude.ai and Claude Code, Anthropic announced on October 21, 2026. With the connector, an engineer can pull up a finding, meaning a vulnerability the product has reported, ask Claude about it, start the fix, and mark it resolved, all in the same session.